Priya runs platform engineering at a logistics company. A new team just got its own workspace in the company's Claude organization, and she wants that team's traces to appear in the monitoring target that several other teams already report to.

The Claude API has a beta organization endpoint for this, Add a Telemetry Destination Workspace. A telemetry destination is where the spans (trace records) of workspaces get sent, and it can carry a list of workspaces. Each call puts one workspace on that list:

```
POST /v1/organizations/telemetry_destinations/{destination_id}/workspaces/{workspace_id}
```

Priya fills in the destination's ID and the new workspace's ID. Her destination's list is of type `include`, so the team's spans start going there. Had the list been of type `exclude`, the same call would have stopped them. Onboarding three teams would take three calls.